**Q: I've built on Zoom before, and I assume the Zoom plugin for Claude sends questions about scopes and tokens to a dedicated auth skill. Is that correct?**

Yes. In the partner-built Zoom plugin in Anthropic's knowledge-work-plugins repository, the Query Routing Playbook of the `zoom-general` skill has a table that maps signals in a developer's query to specialized skills. The signals "OAuth, scopes, S2S, token strategy" route to `zoom-oauth`, the skill for authentication and authorization design. The playbook also gives `zoom-oauth` a place in the order of skills: after `zoom-general` does triage and architecture, `zoom-oauth` is added if any protected resource access is required.